`api_key` is the client setting that accepts a short-term API key on Claude Platform on AWS, the Anthropic-operated service on AWS infrastructure. Such keys exist for cases where SigV4 request signing isn't practical, for example browsers and simple scripts. A key is minted with the token-generator package for the SDK language in use. Its lifetime is the lesser of three values: the requested duration, the expiry of the underlying credential, and 12 hours.

```python
from anthropic import AnthropicAWS

# Python: region and workspace ID still come from the environment
client = AnthropicAWS(api_key="...")
```